A freelance designer added one line to his Claude Code settings to allow moving the session into his client folders. The next day he ran `/cd` to a personal project elsewhere, and the command refused instead of asking him to trust the folder as it used to.

His entry was a `Cd` allow rule:

```json
{
  "permissions": {
    "allow": ["Cd(~/clients/**)"]
  }
}
```

Adding any `Cd` allow rule switches `/cd` to allowlist mode. In that mode the resolved target directory must match one of the allow rules, or `/cd` refuses. With no `Cd` rules configured, `/cd` keeps its default behavior and prompts the user to trust an unfamiliar directory. He can add a second allow rule, such as `Cd(~/personal/**)`, or remove all `Cd` rules to get the default prompt back.